**Where to find help with SSO, SCIM, seats and rollout**

Administrators who need guidance on SSO, on SCIM or on managing seats for Claude Enterprise, or who want a playbook for rolling it out, can find all of these topics in one place. That resource is the Claude Enterprise Administrator Guide, and its address is https://claude.com/resources/tutorials/claude-enterprise-administrator-guide. It is also a related resource for people who restrict MCP servers in Claude Code for their organization.